A task that waited 9.5 seconds dropped to 5.7 seconds with no loss of accuracy in a November 2026 Claude Cookbook demo on the Claude API. In the slower version, Opus 5.5 looked up three independent facts in a claim record one turn at a time and then decided the claim. In the faster version, three Haiku 5.5 requests found those facts at the same time and Opus 5.5 decided from their answers. All five decisions were correct either way, with low effort on every request and times reported as medians of five runs. Those parallel helper requests are called subagents. Timings can differ from run to run.